Kenji runs a nightly job that has an agent tidy up a repository through the TypeScript Agent SDK. Some mornings the work is half finished, and his log says only "done", because he prints that word whenever the loop exits.

The final result message, `SDKResultMessage`, tells him how the run ended. It has `type: "result"` and is a union of two arms, told apart by `subtype`. The success arm has `subtype: "success"`. The error arm has one of four values: `"error_max_turns"`, `"error_during_execution"`, `"error_max_budget_usd"` or `"error_max_structured_output_retries"`.

```typescript
import { query } from "@anthropic-ai/claude-agent-sdk";

for await (const message of query({ prompt: "Remove unused imports" })) {
  if (message.type === "result") {
    console.log(message.subtype, message.is_error);
  }
}
```

Kenji logs `is_error` next to `subtype`, since a `success` result has `is_error: true` when the turn ended in an error such as a failed API request.